**Decision guide: choosing a first play from Claude Academy's AI-native SDLC playbook**

Claude Academy's AI-native SDLC playbook organizes changes to the software development lifecycle (SDLC) into plays. Because the plays are modular, an organization can transform different stages at different times, in the order its own needs suggest.

**Step 1: Locate yourself.** The playbook treats the traditional SDLC and the Claude-supported AI-native SDLC as opposite ends of a spectrum, with most organizations somewhere in between. Decide which stage you want to move first.

**Step 2: Look for a play with no prerequisites.** Six plays depend on nothing else:

| Stage | Play |
|---|---|
| Plan | Capture as intent.md |
| Build | Claude Code plan mode as the default starting point |
| Build | The CLAUDE.md |
| Build | Skills as institutional knowledge |
| Test | Give Claude a feedback loop |
| Deploy | Hooks as approval gates |

Build offers three starting points, while Plan, Test and Deploy offer one each. No Design or Maintain play is among the six.

**Step 3: For any other play, check what it depends on.** Every play names its dependencies under "Prerequisites," and the playbook's dependency graph illustrates them. A solid arrow points to the plays that build on a given play, and a dotted arrow means that the play helps but is not required.

**Step 4: Read the whole play before starting.** Each one explains what changes, how to get started, the concrete steps for implementation, the governance considerations, and how you measure whether it worked.